"Later this quarter" is a better thing to tell customers than a specific date the team might miss, because the aim is honesty about timelines without overcommitment. A related limit applies to known issues: one belongs in a customer update only if it is customer-impacting and the team has a resolution plan. Both pieces of advice are among the customer update tips in the stakeholder-update skill, part of Anthropic's product-management plugin.